A puzzle-game studio wants a slider in its internal level-design tool, so that designers can ask Claude for a light pass or a deep analysis of a level. The developer needs to know which stops the slider can have.

The Claude API's `output_config.effort` parameter fits, since it controls thinking depth on models such as Claude Opus 5.6. It takes five named values: `low`, `medium`, `high`, `xhigh`, and `max`. The slider gets five positions, each mapped to one of those strings. The value sits inside the `output_config` object, as in this TypeScript SDK request:

```typescript
const response = await client.messages.create({
  model: "claude-opus-5-6",
  max_tokens: 16000,
  output_config: { effort: "high" }, // low | medium | high | xhigh | max
  messages: [{ role: "user", content: "Is this level solvable? ..." }],
});
```

On Claude Opus 5.6 the default is `medium`, a natural starting position for the slider.